`Session creation failed` means Claude Code could not allocate a VM for a new cloud session. A session that stalls at provisioning has the same cause. Three checks apply:

* Look at status.claude.com for cloud session incidents.
* Retry after a minute, since capacity is provisioned on demand.
* Confirm that your GitHub connection can reach the repository, using the steps for when no repositories appear after connecting GitHub.